Omar, an operations coordinator, has Claude Code pull records from an artifact's database so it can analyze them. On an older version he would step away for coffee and return to find the work paused, waiting for him to approve access to a folder, even though Claude was only saving the data into the session's scratchpad.

Updating Claude Code resolves that pause. Version 2.1.269 (September 11, 2026) changed artifact database reads that save into the session scratchpad so that they no longer stop for working-folder approval.

The change is specific. It covers reads from an artifact database whose results are saved into the session scratchpad. Omar checks which version he has before leaving such a job unattended:

```
claude --version
```

With 2.1.269 or later, those reads go ahead without the working-folder approval stop.